**Q: I'm new to the Legal plugin. When `/review-contract` flags something as negotiable, does it just tell me it's off-standard, or does it give me something to work with?**

You get material to negotiate with. For every YELLOW (Negotiate) deviation, the `/review-contract` skill in Anthropic's knowledge-work-plugins repository instructs Claude to include three things. The first is specific redline language, meaning proposed contract edits, that brings the term back to your organization's standard position. The second is a fallback position you can use if the counterparty pushes back. The third is the business impact of accepting the clause as-is compared with negotiating it. Have qualified legal counsel review the output before relying on it, since the plugin does not give legal advice.